**Q: My understanding is that the FDA meeting the clinical-trial-protocol skill asks for goes by different names for devices and drugs, and the device one is the Q-Submission. Have I got that the right way around?**

You have. The clinical-trial-protocol skill in the anthropics/healthcare GitHub repository lists an FDA Pre-Submission meeting among the things required before proceeding with a clinical study, and it names the meeting by product type. For medical devices it is a Q-Submission, and for drugs it is a Pre-IND. The skill generates protocols for both kinds of intervention, and its disclaimer says the preliminary protocol it produces is not a substitute for that meeting in either case.